A session that was created while its agent had the `coordinator` type in Claude Managed Agents (beta) is left unchanged when the agent's type changes. The abilities that the new configuration brings, such as starting workflow runs or defining subagents, don't reach that session. To get them, a developer creates a new session once the agent has been updated. This is how the move of an agent's `multiagent` block to `multiagent_20261001` takes effect, on every supported platform except Amazon Bedrock, where that type isn't offered.